A session `budget` is a hard ceiling on list cost in Claude Managed Agents (beta), where list cost means the session's consumption priced at public list rates. Enforcement happens between model requests and not in the middle of one. When a request carries the running total over `max_list_cost`, that request still completes, and only then does the session stop issuing new ones. As a result, the final list cost can land a fraction past the cap.